**Telling which tool a session came from**

Kofi runs IT enablement at a biotech company and plans training by tool. He has been guessing from job titles whether people work in the terminal, the desktop app or the browser.

Each session listed by the Claude Compliance API at `GET /v1/compliance/apps/sessions/local` has a `product_surface` field that names the product it ran in. Its values include:

- `cowork`: Cowork in Claude Desktop on the user's machine
- `claude_code`: Claude Code
- `claude_science`: Claude Science
- `claude_in_chrome`: the built-in chat of the Claude in Chrome browser extension

Kofi can group sessions by this field, with two cases to handle. The value is `null` when the surface was not recorded. New values also appear as coverage expands, so his report should treat an unrecognized value as opaque, for example by showing it unchanged instead of failing on it.